**A connector tool fails in an older chat**

A tool that can only run as a long server-side job may fail in a claude.ai chat or Cowork session you already had open. There are two steps, in order. Begin a fresh chat or session and call the tool again, and should that attempt fail as well, move to a terminal session of Claude Code. The first step exists because some existing chats lack MCP tasks, the jobs that a Model Context Protocol (MCP) server runs itself.